Special cases in an upgrade of self-hosted Claude Managed Agents are particular Kubernetes, Docker Compose, database, sign-in and network setups that call for extra work. Two defaults govern that work. It takes place while the old release is still running, and any setting you change is changed only in the new release's files. An individual case can state different instructions, and those then take priority over the defaults.